Formal reviews of Model Context Protocol (MCP) Specification Enhancement Proposals (SEPs) are scheduled by release managers within the review window of the release cycle, and both author and sponsor have the option to present. A proposal enters the queue at voting.modelcontextprotocol.io/p/seps through the lead of its working group or the sponsoring Core Maintainer. Beforehand, the sponsor confirms that the PR description links the sponsorship decision and the earlier discussion, then changes the status to `in-review`.